**Mentoring conversation: showing a Claude reply live and keeping a copy**

*Junior:* My Python help-desk tool should show Claude's answer while it is being written and print the whole message afterward. Do I need two requests?

*Mentor:* One is enough. The Anthropic Python SDK has a streaming helper, `client.messages.stream(...)`, which you open as a context manager. Here it is on the async client:

```python
import asyncio
from anthropic import AsyncAnthropic, DefaultAioHttpClient


async def main() -> None:
    async with AsyncAnthropic(http_client=DefaultAioHttpClient()) as client:
        async with client.messages.stream(
            max_tokens=1024,
            messages=[{"role": "user", "content": "How do I clean a keyboard?"}],
            model="claude-opus-5-6",
        ) as stream:
            async for text in stream.text_stream:
                print(text, end="", flush=True)
            print()

            message = await stream.get_final_message()
            print(message.to_json())


asyncio.run(main())
```

*Junior:* Which line gives the live display?

*Mentor:* The `async for` over `stream.text_stream`. Each piece of text is printed as it arrives, with no line break between pieces.

*Junior:* And the copy?

*Mentor:* Still inside the block, `await stream.get_final_message()` hands you the complete message, and `message.to_json()` turns it into JSON. Had you streamed through `client.messages.create(..., stream=True)`, you would have received only events, with no final message built for you.

*Junior:* What is `DefaultAioHttpClient` doing there?

*Mentor:* It picks the HTTP backend. The SDK uses `httpx2` by default, and `aiohttp` is the alternative for better async concurrency. Two steps turn it on: run `pip install "anthropic[aiohttp]"`, then pass `http_client=DefaultAioHttpClient()` to `AsyncAnthropic`. The client is opened with `async with`, and your requests go inside that block.